**Checklist for gVisor sandboxes on an Amazon cluster**

Before sandbox pods of self-hosted Claude Managed Agents can run under gVisor on Amazon EKS, confirm these items:

- The upstream Agent Sandbox controller and its extensions are installed.
- The network plugin enforces NetworkPolicy.
- A node group has gVisor's `runsc` registered in containerd as a handler called `runsc`.
- Its nodes carry the label `cma.anthropic.com/sandbox-node=true` and the taint `cma.anthropic.com/sandbox-node=true:NoSchedule`.

Registering the `gvisor` RuntimeClass against the handler is the chart's job. The value that selects this setup in `cma-values.yaml` is `platform: eks`.